**Oral exam transcript: responding to a leaked signing key**

*Examiner:* You operate self-hosted Claude Managed Agents with agent identity, so your servers sign short-lived tokens that name each agent. The private key turns up in a shared chat. Where do you start?

*Candidate:* With the published key set, immediately. I replace it with a set whose only member is a new key, clear the cache of the web host that serves it, and restart every server on the new key.

*Examiner:* How would you know that the restart took hold?

*Candidate:* Each server logs a `signing_key_id`, and I check that it shows the new key's ID on all of them. I also make sure the leaked key is absent from `published_key_files`.

*Examiner:* So the incident is closed?

*Candidate:* No. The receivers, the MCP servers and gateways that verify our tokens, go on accepting the leaked key until the new set reaches them. I ask each owner to fetch or paste it now.

*Examiner:* An owner replies "done". Is that sufficient?

*Candidate:* I need confirmation that every instance dropped the leaked key. After that, the owner revokes each session or credential that was issued for our tokens.

*Examiner:* Your deployment also uses workload authorization grants. Does that change whom you contact?

*Candidate:* It adds people. Each authorization server is a receiver in a leak, exactly as it is in a planned key change, and the client registration for each `client_id` setting is one too. The administrator of every authorization server gets every key set that we publish, this one included.